**Slow webhook responses and RTMS disconnects**

The RTMS webhooks reference in the Zoom plugin (`partner-built/zoom-plugin` in Anthropic's knowledge-work-plugins repository) calls a slow webhook response "The #1 cause of random disconnects". RTMS is the Zoom feature whose webhook events announce a stream that an app then connects to. When the app's webhook handler takes too long to answer, Zoom assumes the delivery failed and retries it. That retry creates a second connection, and because only 1 connection is allowed per stream, the second connection kicks out the first.